A service rejects an agent's form-encoded token request with an authentication error, and the Claude Managed Agents (beta) vault credential behind it was made in the Claude Console. The likely explanation is that the request body carried the unsubstituted placeholder, because environment variable credentials created there start out header-only. For new credentials, turn on body injection in the Console's creation form. An existing credential is fixed through an update that sets `{"injection_location": {"body": true}}`.